After a company-wide transfer, a retail chain's Owner sees projects and templates arrive but no brand kits. The Design systems setting in Claude (Organization settings > Artifacts, under Templates) is off, its default on Enterprise plans. While it's off, design systems don't move from standalone Claude Design, though "Move everything" still moves projects and templates. No one can pick a design system for new decks, designs, or chats, and no default applies.

Nothing is deleted, and existing design systems still open from their links. The exception is the HIPAA-ready configuration, where they don't open until the setting is turned back on.

The Owner turns on Design systems, goes to the Artifacts page, and clicks "Move what's left" in the banner or chooses it from the Claude Design menu.